**Incident review: a release held because of the wrong Google Cloud client**

*Summary.* A TypeScript service built on the Claude API was scheduled to move to Claude Models on Google Cloud (Anthropic managed), the Claude API that Anthropic operates and customers reach through a Google Cloud project. A pre-release check found that the branch instantiated `AnthropicVertex`, and the release was held for a day.

*Cause.* The engineer searched for "Claude on Google Cloud" and followed material about Google Vertex AI. Google runs Vertex AI, and Claude there is now documented as "Claude Models on Google Cloud (Google managed)", within Google Cloud's Agent Platform. The two names differ only in the parenthetical, yet they denote separate products. `AnthropicVertex` belongs to the Google-managed one, whose endpoints, request format and feature set are its own.

*Fix.* The team installed the package for the Anthropic-managed offering, whose clients are in beta:

```bash
npm install @anthropic-ai/google-cloud-sdk
```

```typescript
import { AnthropicGoogleCloud } from "@anthropic-ai/google-cloud-sdk";

const client = new AnthropicGoogleCloud();
```

*What stayed as it was.* The service's request bodies, streaming logic and response parsing needed no edits, since the Anthropic-managed platform uses the Claude API's versions of all three, along with its `anthropic-version` and `anthropic-beta` headers. The configured model ID `claude-sonnet-5-6` also stayed, because IDs on this platform are the Claude API's, written without a prefix or an `@` date separator. The URL does differ from the Claude API's, and the client builds it.

*Action item.* Tickets that mention Claude on Google Cloud must now say "Anthropic managed" or "Google managed", and reviewers compare that label with the client class in the diff.